Text meant to appear at 12pt needs `size: 24` in the `docx` JavaScript library, because the number is double the point size; 14pt is written as 28 and 16pt as 32. A document-wide default of 12pt Arial therefore looks like this inside the `styles` object:

```javascript
default: { document: { run: { font: "Arial", size: 24 } } }
```

The docx-js.md tutorial in Anthropic's Resume Generator demo names the default font setting by its full path, `styles.default.document.run.font`.